Climbing-gym members photograph bouldering walls at 1400×1050 px, and an app asks Claude where the holds are. The developer wants a quick check that predicts whether Claude will shrink a photo.

The number to compute is the visual token cost: one token per 28×28 pixel patch, or `⌈width / 28⌉ × ⌈height / 28⌉`. In Python:

```python
import math

def count_image_tokens(width: int, height: int) -> int:
    return math.ceil(width / 28) * math.ceil(height / 28)

count_image_tokens(1400, 1050)  # 50 x 38 = 1900
```

Claude's budget is 1,568 tokens on the standard resolution tier and 4,784 on the high-resolution tier. At 1,900 tokens, the wall photo gets resized on the standard tier but fits the high-resolution one. This token limit determines the final size of nearly all photos and screenshots. A complete check also covers the edge limit (1,568 px and 2,576 px respectively), which takes over for elongated images.